**Producing an MP4 of a Zoom meeting from raw streams**

A single `output.mp4` file with synchronized audio and video can be built from two raw files: `video.yuv`, holding YUV420 video, and `audio.pcm`, holding PCM audio. FFmpeg performs the merge. The files are written by a bot that has joined the Zoom meeting, called StartRawRecording and subscribed to the audio and video streams. In "High-Level Scenarios for Meeting SDK Linux", a guide in the partner-built Zoom plugin for Claude, this architecture is called the Recording Bot.